Workshops tend to derail when half the room is still setting up credentials for third-party services. The Claude Agent SDK workshop (anthropics/agent-sdk-workshop, Python) avoids this by serving all tool data from local JSON, leaving the Claude API as its sole network dependency. An attendee therefore brings a single credential, and maintainers who extend the repo keep it that way by introducing no further external keys. That one credential is `ANTHROPIC_API_KEY`.